**`*.frame.claudeusercontent.com` in Claude Code allowlists**

`*.frame.claudeusercontent.com` is a host from which Claude Code can fetch artifact content. A cloud environment's **Allowed domains** list doesn't need it for sessions to read artifacts: when the list leaves it out, Claude Code reads the content through the session's connection to Anthropic. Two situations call for the host. Add it to the environment's list when sessions open another organization's public artifacts, and keep it in the allowlist when you configure the local CLI or a self-hosted runner.